**Runner's written. Kick off the whole Claude eval and start averaging scores?**

Not yet. Run it once as a pilot first, meaning a trial run whose job is to show whether the runner works. If the full input set is cheap to run, the pilot can cover all of it; if it isn't, a handful of inputs is enough. Then, before you compute any metric, open the results and read the row the runner actually wrote. The score printed to the console is a single number and can look reasonable while the row behind it lacks fields that reporting needs, such as `model` or `usage`. Only the written row shows you that, so inspect it first and move on to metrics once it checks out.